**Why does this snippet keep chaining after `.build()`? Looks like a typo.**

*Years of Rust builders have taught me that `.build()` ends the chain. A teammate's Claude Managed Agents code calls `.system(...)` after it.*

Your teammate's code is right. With `AgentCreateParams` in the `anthropic` crate, the builder takes `.name(...)` and `.model(...)`, and `.build()` returns the params value. The system prompt and the agent toolset are then set on that returned value:

```rust
let params = AgentCreateParams::builder()
    .name("Coding Assistant")      // on the builder
    .model("claude-opus-5-6")      // on the builder
    .build()
    .system("You are a helpful coding assistant.") // on the built params
    .add_tool(toolset);                            // on the built params
```

The result goes to the beta method `client.beta().agents().create(params)`.